**Q: Surely the Claude Console and Anthropic's MCP tunnel Helm chart agree on their defaults, so I can click through the federation rule form?**

Not on the audience field. The Console's federation-rule form suggests `https://api.anthropic.com`, while the chart defaults to `api.anthropic.com` with no scheme. The rule's audience and the chart's audience must match byte-for-byte, so keeping both defaults makes authentication fail.

Pick one fix. You can change the Workload Identity Federation rule's audience to `api.anthropic.com`. Alternatively, keep the Console's suggestion and set `api.wif.audience` in `values.yaml` to the same string:

```yaml
api:
  wif:
    audience: "https://api.anthropic.com"
```

This affects programmatic-access installs of MCP tunnels on Claude Platform, which are in research preview.